An independent market researcher used AI to help prepare a report and several charts for a client. The file is ready to send, and he is unsure whether to mention the help or how much to say.

Claude Academy, Anthropic's educational resource for AI users, covers this moment. According to Anthropic's post of August 20, 2026, it teaches learners how to ethically disclose AI use to colleagues, customers, and other stakeholders. That includes explicitly stating how AI was used in producing documents, analyses, or media before sharing them with others. For the researcher, this means telling the client how AI contributed to the report and charts, and doing so before he shares them. Anthropic places disclosure under its principle that safe and effective AI use extends far beyond the interactions someone has with AI.